# How to take control of Claude's cloud browser on web and desktop

Claude's cloud browser runs on Anthropic's servers. It is a beta feature that is rolling out gradually on Pro, Max, and Ultra plans and isn't available on Free, Team, or Enterprise plans. These steps cover the web and desktop versions of Claude.

**Before you start:** a page has to be open in the cloud browser, because "Take control" shows only then. If the browser has stopped, ask Claude to open the page again.

1. Find the cloud browser's card in your chat or task.
2. Select the side panel icon. Its tooltip reads "Open browser in side panel."
3. Select "Take control."
4. Complete your step, such as signing in to a site. Claude can see what you enter here.
5. Select "Hand back to Claude."

## Check your sign-in before step 5

A sign-in carries over when you hand the browser back. Claude stays signed in to that site in that chat or task, and it can act as you there.

If you don't want Claude acting as you, sign out while you still have control. There can be two places to do this:

- the site itself
- any account you used to sign in to the site, such as Google or Apple

For example, if you entered a booking site with your Google account, sign out of the booking site and of Google, and only then select "Hand back to Claude." Don't close the side panel first, since closing the browser's panel also returns control to Claude.